**Q: MCP tunnel on Claude Enterprise, with two extra hosts added. Changing cert option. Can I just spin up the new install next to them?**

Remove one of the two added hosts first. A certificate option change puts a second install on the tunnel while the first is still running, and the two share the tunnel's limits. Across all installs there should be at most three tunnel clients, a term that covers both pods and hosts. Past that total, one client can be refused.

The removal is temporary. After the second install passes the setup page's tool call test, you add the host back and use the second install as its first host.